**We run Wiz. Can it tell us anything about the AI projects people have set up in Claude, or whether risky material is sitting in them?**

It can, through the Wiz connector for the Claude Compliance API. The connector lets an organization discover AI projects, models, and users. While doing so, it identifies security risks such as elevated roles or sensitive data within knowledge bases.

The Compliance API is open to Claude Enterprise plans and Claude Platform customers, but the data differs by product. For Claude Enterprise, it includes conversation content (chats, uploaded files, and projects) and activity feed events such as logins and admin actions. For Claude Platform, it provides activity feed events, and conversation content (prompts and model responses) is not available.